**Worked example: one filing moves from `due_soon` to `current`**

Suppose a company tracks a Delaware annual report with the entity-compliance skill from the corporate-legal plugin in anthropics/claude-for-legal.

When the tracker is initialised, the filing is due within 90 days and has no `last_filed` date for the current period, so the skill's rules make it `due_soon`. Had the due date already passed with nothing filed for the period, it would be `overdue`. A missing `formation_date`, or a state absent from the reference table, would have made it `unknown`, and a `last_filed` date inside the current period would have made it `current`.

In the report the item appears under the heading for filings due within N days, beside its registered agent. The other headings cover overdue items, filings made in the last 90 days, unknown status, agent-managed entities and good standing.

After filing, the attorney runs `/corporate-legal:entity-compliance --update` and says:

> "We filed the Delaware annual report for [Entity] on March 1. Fee was $450."

The skill has Claude set `last_filed` to the March 1 date, `last_fee` to $450 and `status` to `current`, and refresh `last_updated` in the metadata.

A different user changes one step. If `## Who's using this` in the plugin's CLAUDE.md lists the role as Non-lawyer, Claude first asks whether an attorney or qualified registered agent reviewed the filing, and records the new `last_filed` date only after an explicit yes. The skill explains that such a filing with a Secretary of State is a formal representation by the entity, costs fees, and, if missed or wrong, can cause loss of good standing or franchise-tax defaults.